# Code review: an agent loop that keeps discarding its prompt cache

This loop uses Anthropic's Python SDK against the Claude API with auto caching, where a top-level `cache_control` lets later calls reuse the already-processed prefix. The helpers `summarize`, `pick_model` and `tools_for` are the author's own.

```python
for question in questions:
    messages = summarize(messages)
    messages.append({"role": "user", "content": question})
    r = client.messages.create(
        model=pick_model(question),
        max_tokens=512,
        system=SYSTEM_PROMPT,
        tools=tools_for(question),
        messages=messages,
        cache_control={"type": "ephemeral"},
    )
    messages.append({"role": "assistant", "content": r.content})
```

**`summarize(messages)` on each pass.** This compacts the conversation every turn. Rewriting history invalidates the cache from the rewritten point onward, so the conversation is paid for again and again. Please prune only occasionally. If the model runs a preserved thinking check, there is a second cost: the rewrite also invalidates every thinking block that comes after it.

**`pick_model(question)`.** Caches are kept per model. Whenever this returns a different model string mid-conversation, the cache resets. Choose the model once, before the loop.

**`tools_for(question)`.** A new set of tools is a byte change above the breakpoint, and like a timestamp it incurs a new cache write. Pass a fixed `TOOLS` list. Anything that really varies should travel in the newest user turn, with earlier turns left untouched.

**Before adding per-question effort.** Varying the top-level `output_config.effort` between requests would break the cache too, because the effort level is rendered into the prompt. Keep it constant for the conversation. On models that support it, a per-message effort change (beta) adjusts effort while keeping the cache.

The suggested revision replaces two arguments with `model=MODEL` and `tools=TOOLS`, and moves `summarize` out of the per-turn path.